**An administrator re-enabled the default model, but Claude Code still isn't using it**

Ten minutes is the wait that matters when an administrator turns a current default model back on in Amazon Bedrock. Launch Claude Code once at least that long has passed since its last startup check, and the model becomes usable again. The delay exists because Claude Code tests model access when it starts, and a model your account couldn't invoke can stay recorded as refused on that machine for as long as one day. This behavior is known as remembered model refusals.